A product manager at a real-estate startup asks how many tokens the listing-search assistant saves by dropping old lookups. The developer plans to count each prompt twice, once with trimming and once without.

A single call is enough. When a request to the Claude API's token counting endpoint includes a `context_management` configuration, the response carries both figures. That configuration belongs to context editing, the beta feature (header `context-management-2025-06-27`) that clears history server-side. `input_tokens` is the count after clearing, and `context_management.original_input_tokens` is the count before any clearing:

```json
{
  "input_tokens": 25000,
  "context_management": {
    "original_input_tokens": 70000
  }
}
```

Here a 70,000-token prompt shrinks to 25,000, a saving of 45,000 tokens. In Python, where `response` is the result of `client.beta.messages.count_tokens(...)`, the subtraction is one line:

```python
savings = response.context_management.original_input_tokens - response.input_tokens
```

The original count is nested under `context_management`, while the final count sits at the top level.